An agent in the Claude Console needs an address before it can use a Model Context Protocol (MCP) server hidden in a private network, and so does a Messages API request made through the MCP connector. A documentation server, for example, might be addressed as `docs.<your-tunnel-domain>`. That address is the per-server hostname under your tunnel domain, which MCP tunnels on Claude Platform, a research preview, give to each exposed server.